**Staying on AWS without giving up batches or code execution**

AWS customers who find that Amazon Bedrock has no Message Batches, code execution, web search or web fetch for Claude have a second AWS option. It supplies those four at general availability, along with programmatic tool calling, Agent Skills, `inference_geo`, the Models API and the Files API. The advisor tool, the MCP connector, message threads, OpenTelemetry API spans and self-hosted sandboxes are there as betas, just as on the first-party Claude API. This Anthropic-operated offering, with same-day parity, is Claude Platform on AWS.